A subword tokenizer assigns one token, meaning a chunk of text with a numerical ID, to each word or part of a word. It chops rarer words into pieces: "tokenizer", for example, can become " token" and "izer". As a result, the vocabulary does not have to include as many specialized words. Since Claude usage is counted in tokens, a word split this way counts as more than one.